**The `user.message` event on a Bedrock thread stream**

`user.message` is the event shown in the example response of Stream Session Thread Events for Claude Managed Agents (beta) on Amazon Bedrock. It has an `id` beginning with `sevt_`, a `content` array of blocks such as text blocks, a `processed_at` timestamp, and a `sent_by` object that identifies an AWS IAM role through `arn`, `role_id` and `type: "role_actor"`.

```json
{
  "id": "sevt_011CZkZGPp1iBcp4kaQSihUm",
  "content": [
    {
      "text": "Summarize claim 2291.",
      "type": "text"
    }
  ],
  "sent_by": {
    "arn": "arn:aws:iam::111122223333:role/ExampleRole",
    "role_id": "AROAEXAMPLEID",
    "type": "role_actor"
  },
  "type": "user.message",
  "processed_at": "2026-03-15T10:00:00Z"
}
```